A Tres Finance transaction gets mapped by whichever ERP rule it matches, and the other rules are ignored, right?

No. As the tres-erp-rule-suggestions skill in the TRES Finance plugin for Claude Code describes the rule engine, a transaction can match multiple rules, each setting different account fields, and the engine accumulates accounts from all of them. One transaction might get its `inventory_account` from an asset rule, its `income_account` from a tag rule, and its `fee_account` from a wallet rule. When two matching rules set the same account field, the more specific rule, meaning the one with more conditions, takes precedence over the broader one.